**I tried to change an admin's role through the Admin API and got a bare 400 with nothing in `error.details.error_code`. How do I debug that?**

Start with your credential and the address you're sending from. In a Claude Console organization, the conditions for managing admins are these:

- An access token from signing in with the `ant` CLI works if you're an admin, and it must come from a listed address when IP allowlisting is on.
- A token from a federation rule with `org:admin` doesn't work.
- An API key works only with the exception for API keys turned on, and a personal or service account key also needs an admin as its linked account.

If you meet the conditions, your organization might not support managing admins through the API. Try the change in the Claude Console.